Halfway through a long streamed report, Claude Fable 5 gets blocked by a safety classifier. Gustavo's app, which handles fallback in its own code, clears the screen and asks Claude Opus 4.8 to start over. Users dislike watching several paragraphs vanish.

He can keep those paragraphs. When a Fable 5 request is blocked in the middle of streaming output tokens, `stop_details` includes `fallback_has_prefill_claim: true` alongside the `fallback_credit_token`. That flag means the follow-up Opus 4.8 request may append the partial output as an assistant prefill, which is text placed at the start of the assistant's reply, and continue from where Fable 5 stopped. Opus 4.8 requests normally do not allow this.

Gustavo checks for the flag, then redeems the token with the `anthropic-beta: fallback-credit-2026-06-01` header. The token is valid for 5 minutes after the block, from the same organization and workspace.